After Tomasz, who runs a two-van moving business, finishes setting up a report with Claude, the attempt to store its definition in the usual place fails. He needs to know whether his work is lost.

It shouldn't be. In an installed runtime the skill folder is often read-only, so appending to `saved_reports.md` fails. For that case, the report-builder skill in Anthropic's small-business plugin tells Claude not to drop the definition and not to pretend it saved. Claude writes it to `report-definitions.md` in the working directory, then tells the owner exactly where it went and what to do with it. The skill supplies the wording:

> "Saved the definition to report-definitions.md in this folder. Keep that file with your reports — drop it back in the chat next time and I'll rerun this without asking you anything."